**I canceled Claude Max for a few months and came back recently. I assume that makes me a new subscriber for the Fable 5.2 resets?**

It doesn't. The number of Fable limit resets you receive for the Claude Fable 5.2 launch (one to three, each restoring usage spent on Fable models) depends on subscription length, measured at the November 9, 2026 launch from your first paid bill. Canceling and returning, pausing, or switching plans leaves that starting date alone.

For premium seats on Team plans and on legacy seat-based Enterprise plans, the date that counts is the organization's first paid bill rather than the individual's. As a result, every premium seat in one organization gets the same number of resets.